**Path handling in `api-policy.sh`**

`api-policy.sh`, Claude Academy's example Claude Code hook for API endpoint files, treats two locations separately. First it strips `/claims-api/routes/*` from the end of the edited path in `$file` and changes into what remains, which is the checkout that holds the file. If that `cd` fails, it exits 2. Then it runs the check script from the project directory, `$CLAUDE_PROJECT_DIR`, and passes the file's path relative to the checkout.

```bash
cd "${file%/claims-api/routes/*}" || exit 2
"$CLAUDE_PROJECT_DIR"/scripts/check-endpoints.sh "${file#"$PWD"/}"
```